The build is green, yet Rin's agent never takes a screenshot of the dashboards it is meant to review. Out of React habit, she wrote that action as `screenshot = async (ctx, input) => { ... }` on her driver class.

For the beta browser toolset (`browser_toolset_20260801`), the Anthropic TypeScript SDK sends any member that a driver does not override to the API as `enabled: false`. This lets a driver implement only the members its backend supports. A member written as an arrow-function field compiles but is not detected, so it is also sent as `enabled: false`. Rin fixes it by writing a method:

```ts
protected override async screenshot(ctx: BetaToolsetCallContext, input: Beta.BetaBrowserScreenshotInput) {
  return { data: await this.backend.pngBase64(input.tab_id) };
}
```

Members her backend cannot perform, such as `zoom` or `hold_key`, she simply leaves out of her `BetaAbstractBrowserToolset20260801` subclass.